**Q: Does every Docker Compose box behind a Claude Enterprise MCP tunnel generate its own TLS certificate?**

It doesn't. The hosts have two roles. The "first host" is simply the one you set up first, and it ran the setup component, unless you use your own server certificate. Any host that you bring in later is an "added host", and it uses the first host's server certificate and certificate authority (CA).

In practice you copy `data/tls.crt` and `data/tls.key` from the first host to the added host, and you don't run setup on the added host. When setup issued the certificate, only the first host renews it, so each new certificate has to be copied over as well.